Claude 3 Opus, which Anthropic described as a "powerful model for complex tasks" with a 200K context window, was one of the models supported when the Message Batches API launched. In the October 8, 2024 announcement, its batch pricing was $7.50 per million input tokens and $37.50 per million output tokens.